No training by default, the same retention, visibility to colleagues only when the conversation is shared, and admin access only through routes like the Primary Owner's data export: these rules for conversations on Claude Team and Enterprise plans also cover information pulled in from other tools. The reason is that whatever Claude retrieves at request time through a connector, its link to a system such as Slack or Gmail, joins that conversation. Slack, Gmail or any other connected service continues to apply its own terms to the data it handles.